**What removes old Sealed Safety Data from a Google Cloud Storage bucket?**

*We use a Google Cloud Storage bucket as customer-owned storage for Enterprise Frontier Safeguards. I figured Anthropic goes in and wipes each sealed object for good on day 28. Correct?*

Two parts of that need adjusting. First, on Google Cloud Storage the deletion comes from your bucket's own lifecycle rules. Second, it happens in two stages: the rules delete each object of Sealed Safety Data after it's 28 days old, and they permanently remove it at least a day later. Permanent removal therefore trails the initial deletion. Sealed Safety Data is the set of prompts, responses, and model reasoning, encrypted in Anthropic's format, that Enterprise Frontier Safeguards (EFS, in beta) requires you to keep in a bucket in your own cloud account.